A freelance writer is putting together a newsletter roundup of sales tools that connect to Claude. For each entry he copies out whatever regulations and standards the vendor itself names, so that readers can compare the entries side by side.

For Lusha, a B2B (business-to-business) database and sales intelligence platform, the statement appears in its listing in the Claude marketplace: "Backed by GDPR, CCPA, SOC 2 Type II, and ISO 27701 compliance." Four items are named there: GDPR, CCPA, SOC 2 Type II and ISO 27701. The sentence is Lusha's listing speaking about Lusha, so the writer records it with that attribution. His entry reads that, according to its Claude marketplace listing, Lusha is backed by compliance with those four, and it links to claude.com/marketplace/plugins/lusha.